Under the rfq-to-quote skill of the Claude for Manufacturing plugin, a repeat part that has a current routing gets no estimating model, yet it still stops at Gate 3 for the estimator's confirmation, since the routing or the drawing may have changed since the last job. A routing that belongs only to an earlier revision is treated as superseded. In that case step 7, the design step, runs as though no routing existed, and the old routing is displayed but never priced.